**Reading Google secrets from a pod**

A cluster operator is moving Claude Code's self-hosted Agent Proxy from a VM into Kubernetes on Google Cloud. The proxy's tokens live in Secret Manager, and he needs to decide which identity the pod will use to read them. His company runs several clusters.

He should set up Workload Identity, so that the proxy reads secrets as its Kubernetes service account's identity. That identity gets the Secret Manager Secret Accessor role on those secrets alone.

Having several clusters adds one more check. He must confirm that nothing else can run as that namespace and service account in any cluster that shares the same workload identity pool, not only in the cluster where the proxy is deployed.